Debugging a rejected call to the Access Transparency transparency log (beta) starts with the key. An expired, deactivated or invalid key maps to `401`, and a missing scope maps to `403`. No key, or one that is neither a Console Admin API key nor a Compliance Access Key, maps to `404`. If the key is fine, the requested position may be unavailable or the key may have no log to read, and both give `404` as well. The Compliance API deliberately withholds whether that organization has no log yet, does not exist or lies outside the key's scope.